**Why an MCP client may refuse an OpenID provider**

A Model Context Protocol (MCP) client that reads an OpenID provider's metadata and stops before authorizing may be obeying a MUST in the 2026-07-28 specification. Clients have to check the OpenID Connect Discovery 1.0 response for a field that shows support for PKCE (the safeguard for authorization codes), and they cannot go on without it. The fix lies with the authorization server, which MUST publish the field to be MCP-compatible, even though OpenID Provider Metadata never defines it. That field is `code_challenge_methods_supported`.